# Design note: where to look when Claude Code runs inside WSL 2

When Claude Code Desktop on Windows runs a Code session in a WSL 2 distribution, the Claude Code process lives inside that distribution. An administrator's four usual questions are therefore answered in four different places.

**Why was the session denied?** Claude Desktop makes that decision, so its logs hold the answer. **Help > Troubleshooting > Show Logs in File Explorer** puts a copy of the log folder in Downloads. In that copy, `main.log` records `[wslPolicyGate] denying WSL session` followed by a parenthesized reason, for example `(cli-file-present)`.

**Which policy applies?** The process finds managed settings (organization policy that takes precedence over local developer configuration) through the WSL discovery path. Policy stored in Windows-only sources stays out of reach until `wslInheritsWindowsSettings: true` is deployed in the HKLM registry or the `C:\Program Files\ClaudeCode` file. With that setting, WSL sessions and host sessions share one policy. To confirm it, run `/status` from the Claude Code CLI in the distribution itself; the `Setting sources` line is the one to read.

**What are processes and files doing?** Endpoint detection sensors on the Windows side can't see processes inside the WSL 2 utility VM. Observing in-distro process and file activity calls for a Linux sensor running inside the distribution. The endpoint detection vendor's WSL guidance is the place to check for such a sensor and for the exclusions it needs.

**Which tools did Claude Code call?** Set up OpenTelemetry events to record Claude Code's tool calls in WSL sessions.